**What did Claude Opus 4.5 change for Crunched, according to Anthropic's case study on the company?**

Crunched is an AI Excel analyst built for power users in finance and consulting. Anthropic's case study says that with Claude Opus 4.5, Crunched enables economically useful work that was previously cost-prohibitive. The background is a capacity problem: transactions run under tight deadlines with finite resources, and senior dealmakers keep identifying analyses that would be valuable but cost too much, often because the size of the transaction doesn't justify assigning more associates to the deal. Those are the analyses that Crunched, running on Opus 4.5, made affordable. The case study adds that this pattern extended across project and deal types, and it gives examples from private equity and investment banking.